**Reporting directions with rough sizes**

Some Claude API latency reports state which way each change points and about how large the effect is, separate solid findings from hints, and attach a price for settling each. That format fits a budget too small to re-measure the chosen results in a fresh eval pass. The shortfall is announced at the outset of the work. In a measured latency search, a staged comparison of many speed changes, the unaffordable step is called the final re-run.